**`workflow_run.*` events as a substitute for a runs endpoint**

The `workflow_run.*` events in a session's history are how a Claude Managed Agents (beta) client learns which dynamic workflow runs exist, since the API has no endpoint that lists runs. After a reconnect, the client lists the session's events with `types[]` set to `workflow_run.created` and `workflow_run.status_ended`. A run that was created and has not ended is open. Including `workflow_run.status_running` and `workflow_run.status_idle` in the same filter reveals which open runs are idle.